Grant applications at a community foundation are scored by Claude Opus 5.5, and each score comes back in a fixed shape that loads straight into a spreadsheet. The developer never wrote a checker because the API enforced the shape. The foundation's Claude Platform organization is set up with customer-managed encryption keys (CMEK), and a move to Claude Fable 5.2 is next.

The enforcement came from structured outputs, which covers `strict: true` on tools and `output_config.format` for JSON. In a CMEK organization, Claude Opus 5.5 supports structured outputs, but Claude Fable 5.2 and Claude Mythos 5.2 don't. Each request that moves to `claude-fable-5-2` must therefore lose both `strict: true` and `output_config.format`. The developer also adds validation in the scoring code, checking every response for the expected fields before it reaches the spreadsheet.